**Q: Threshold compaction on the Claude API is ZDR eligible, so it's HIPAA eligible too, yes?**

No. The two statuses are separate, and they differ for this feature. Threshold compaction is the beta capability where the Messages API summarizes older context on its own after input tokens reach a threshold you configure. For zero data retention (ZDR) it is eligible, with restrictions applying to Covered Models. For HIPAA it is not eligible. Both statuses apply to `/v1/messages` when the request uses `context_management`, which is where the `compact_20260112` edit that enables compaction is placed.